Full outbound access for an entire sandbox is the price of letting a Claude Managed Agents (beta) job read sites that nobody could enumerate beforehand. The `limited` mode depends on a prepared `allowed_hosts` list, so it does not fit such a job. The other mode frees `web_search` and `web_fetch`, but it frees everything else in the sandbox as well, and secrets and sensitive files should stay out of it for that reason. The decision belongs to the user, made after hearing this warning. The mode is named `unrestricted`.